To forecast costs, the developer of a board-game rules checker multiplies all tokens by one model's rate, and the spreadsheet never matches the point where jobs pause. Each job is a multiagent session in Claude Managed Agents (beta) with a spending cap, several threads on different models, and an advisor that gets consulted.

A session budget does not use one blended rate. Every thread's consumption is priced at the model that served that thread, and advisor consultations are priced at the advisor model's rates. All of it counts against the one budget that the threads share.

The platform reports the running total as `usage.list_cost` on the session object, which is the figure the cap is enforced against. Per-thread figures are rounded independently and exclude the session's running-time cost, so they do not add up exactly to it.